**Told Claude "wake me at 6:30 AM" on Android and no alarm got made. Timers fail too. Fix?**

Claude for Android relies on your device's standard alarm and timer functions, and alarms are set through the Clock app. Check that app first: it has to be enabled, and it should be up to date. Next, look at your "Do Not Disturb" settings and make sure they aren't preventing alarms. Once both are sorted, ask again with full details. Give AM or PM and any recurring days for an alarm, and say what a timer is for, which helps with its label.